**How `get_context_usage()` gathers its numbers**

`get_context_usage()`, a `ClaudeSDKClient` method in the Python Agent SDK, returns a `ContextUsageResponse` that Claude Code assembles by sending several requests to the token-counting API. Those requests are not part of the message stream, which means that cost tracking built on reading the stream never sees them. Token counting isn't billed on the Anthropic API.